To simplify its code, a social-media caption service caches one access token and plans to use it for every brand it serves. A teammate also suggests charging usage with the tokens obtained when freelancers sign in with their Claude accounts.

Neither plan works under Claude Platform OAuth, which is in beta. What an access token can bill depends on its connection, the record of a link to the app.

A customer's connection ties that customer's Claude organization to one of the service's user profiles, the records representing customers. The customer's access token can bill that customer and no other, so a token from one brand can't charge a second brand. A sign-in connection ties a person's Claude account to the app, and its access token can't bill anyone at all.

The service should store tokens per connection, keyed by the ID that starts with `ocon_`, and select the matching customer's token.